The value `2026-10-21` appears in example requests that read a telemetry destination, an organization's OpenTelemetry export target, through the Claude API. It is passed in the `anthropic-version` header. Retrieve a Telemetry Destination lists that header as an optional string, so it is accepted but not marked as required.

```bash
curl https://api.anthropic.com/v1/organizations/telemetry_destinations/$DESTINATION_ID \
    -H 'anthropic-version: 2026-10-21' \
    -H "Authorization: Bearer $ANTHROPIC_API_KEY"
```